At the end of each feature, Mateo pastes the same long checklist into Claude Code: summarize what changed, list the decisions made along the way, and draft a pull request description. He considered turning the checklist into a dedicated helper, but it depends on the discussion he has just had with Claude.

Skills suit this better than subagents. In Claude Code, Skills are the option to consider for reusable prompts or workflows that run in the main conversation context. A subagent, by contrast, works in an isolated context, and one that isn't a fork of the conversation starts fresh and may need time to gather context.

Mateo can make the checklist a skill so that it runs where the decisions were discussed. A subagent remains the right tool for self-contained work that returns a summary, such as processing log files.